**Design note: delegation and measurement in AI Fluency for Scientists (beta)**

Claude Academy's AI Fluency for Scientists (beta) pairs handing work to AI with ways of checking that work. Its stated outcomes show the pairing: learners practice requesting answers that expose their code, assumptions and sources, getting analysis help on sensitive data without sharing that data, and handing off a full workflow while testing whether the result can be trusted.

The order of the six parts supports this. The first three come before any hand-off. Learners set a collaboration plan and data-sharing rules, give the AI context and goals that carry over between sessions, and adopt seven working habits. The context work corresponds to one of the course's three builds, a workspace where Claude already knows the learner's research.

Part four concerns working agentically, meaning that a whole workflow is handed over. The course contrasts this with chat, where the person directs each step and therefore saves time only while present. A second build belongs here: an agent that finds new papers in the learner's field and sends a weekly report.

The last two parts deal with change in the models. Part five explores the edge of Claude's evolving capabilities. Part six has learners set benchmarks of their own, on the grounds that a new model's public scores say little about one person's work. The third build, a benchmark of five tasks, answers that gap. When a model is released, the learner can see within minutes whether it handles their tasks better.